**Reading errors that end in `(clear_at: 'next_user_message')`**

When a Claude API validation error closes with `(clear_at: 'next_user_message')`, a one-turn system message contains something it can't carry. A non-text block gives `a turn-scoped system message supports text blocks only`. Including `output_config` gives `output_config is not permitted on a turn-scoped system message`. A cache breakpoint on a block gives `cache_control is not permitted on a turn-scoped system message`. All three enforce the content limits of turn-scoped system messages, a beta feature enabled by the header `mid-conversation-system-clear-at-2026-08-21`.